**Q: A teammate archived one of our federation rules last week, and now it's missing when I list rules through the Claude API. Did it get dropped, or am I calling it wrong?**

It's most likely just hidden. List Federation Rules (`GET /v1/organizations/federation_rules`) leaves archived rules out by default. The optional boolean query parameter `include_archived` controls this, and its default is false. Set it to true to have archived rules returned as well:

```bash
curl "https://api.anthropic.com/v1/organizations/federation_rules?include_archived=true" \
    -H "Authorization: Bearer $TOKEN"
```

Here `$TOKEN` is an OAuth access token with the `org:admin` scope. Admin API keys are not accepted by this endpoint.